Amara, a backend developer, has spent an afternoon trying to get a GitHub tool server working in Claude Code against her company's self-hosted GitHub instance. She has rechecked her configuration several times and is about to start over once more.

She can stop. What she is configuring is the GitHub MCP server (MCP is the Model Context Protocol), and it does not work with GitHub Enterprise Server (GHES) instances. It is therefore not supported for Claude Code with GHES.

This limit doesn't extend to most other features. With GHES support, available for Team and Enterprise plans, an Owner connects the instance once, and developers can use cloud sessions through `claude --cloud` or claude.ai/code, Code Review on pull requests, teleport sessions with `--teleport`, and plugin marketplaces. Contribution metrics are the other unsupported feature.